Claude for Government's FedRAMP High authorization is listed on the FedRAMP Marketplace under Palantir Federal Cloud Service – Supporting Services. Anthropic gives the reason: Claude for Government runs on Palantir's FedStart platform. The product connects to a dedicated government environment inside Palantir's FedRAMP High boundary, FedRAMP being a certification for cloud services.